**One agent over time, as seen through `anthropic_beta_bedrock_agents`**

The Anthropic Terraform provider (public beta) lists agents through the data source `anthropic_beta_bedrock_agents`, with one entry per agent in the read-only list `items`. This timeline follows a hypothetical agent and shows what its entry reports at each stage.

**Creation.** The agent's `version` number starts at 1. The `created_at` string records when that first version was created, and `updated_at` records when the version shown was written. Because the agent is not archived, `archived_at` is null. The nested `model` attribute identifies the model that the agent uses, and in a list it carries only the model's `id` string.

**First change.** An update that changes the agent increments `version` to 2. In the list of agents, an entry shows the agent's current version, so the entry now reports 2, and `updated_at` gives the time at which version 2 was written. The value of `created_at` stays where it was, since it refers to version 1 and is the same on every version.

**Second change.** Another update that alters the agent produces version 3, which becomes the number in the list of agents. A list of one agent's versions reads differently: there, each item shows a different version.

**Archiving.** Once the agent is archived, it drops out of the default results, because the Boolean argument `include_archived` is false unless you set it. This configuration includes it again:

```hcl
data "anthropic_beta_bedrock_agents" "with_archived" {
  include_archived = true
}
```

In those results, `archived_at` is no longer null and holds the time at which the agent was archived.